Archiving a vault or an environment on a self-hosted Claude Managed Agents server affects any scheduled deployment (which starts sessions on a schedule) that uses it. The same happens when such a dependency is missing or when the host of an MCP server is blocked. Sessions stop starting, and recovery falls to the scheduled deployment's creator, who fixes the error and then lifts the pause. In these situations the server has moved the scheduled deployment into the paused state.